A tool integration keeps failing when Claude works on Ingrid's remote machines, and she has searched her laptop for logs without luck. She supports Linux, macOS, and Windows servers.

She should look on the host. In a Claude Desktop SSH remote session, the Claude Code engine runs there, and Claude Code writes its MCP server logs to a location that depends on the host's operating system. A Linux host keeps them in `~/.cache/claude-cli-nodejs/`. On a macOS host the folder is `~/Library/Caches/claude-cli-nodejs/`. For a Windows host, Ingrid opens `%LOCALAPPDATA%\claude-cli-nodejs\Cache\`. These locations belong to the SSH user that the session connected as, so she checks under that account.